**I'm already a Claude Startups member. My understanding is that the program keeps running for us even though the cohort is full. Right?**

Yes. Anthropic says Claude Startups, its program for early-stage founders building on Claude, is continuing for current members while the cohort is full and new applications are closed. Your membership includes three things. The first is offers on AI-native tools through the Claude Startup Stack, a set of offers from AI-native companies building on Claude. The second is access to group sessions with Anthropic's Applied AI team, held every other week. The third is invites to Claude Startup events, hackathons, and community meetups.